**How many quizzes are in the Messages API tool use course, and is the quiz the end?**

*I'm expecting a test after every unit. How much time should I block out for them?*

Plan for just one. The Claude Academy course "Tool use with the Messages API" has a single assessment, the "Course quiz", labeled "Quiz 1 of 1" and listed at 10 minutes. It comes right after the lesson "Cut the cost of tool-heavy workflows". The quiz isn't the final item, though. Under the heading "Quiz and next steps", it is followed by one more lesson, "Start fixing your own tools", and then by a completion badge.